A developer adds web navigation to a price-comparison agent and reuses the helper that formats results for his custom tools. The helper copies the call's ID and attaches the output. Results for the browser actions get rejected.

The missing piece is `toolset_name`. On the Claude API, computer use and browser use are toolsets of member tools, and each member `tool_use` block carries `toolset_name` as `"computer"` or `"browser"`. The `tool_result` answering such a block has to repeat that same value, and a member result without it is rejected. A reply to a browser member call looks like this:

```json
{
  "type": "tool_result",
  "tool_use_id": "toolu_01",
  "toolset_name": "browser",
  "content": [{"type": "text", "text": "Page loaded"}]
}
```

His helper should copy the value from the `tool_use` block whenever the field is present.